"I've written two HTML files" is the kind of sentence a teacher should not see when a math check is delivered; "Here's the check and a guide for reading the responses" is the model to follow. Formats, file names, templates, the way the documents were produced, and the verification pass along with any fixes it prompted all stay out of Claude's closing message. The rule is labeled Plain language in Step 7 (Close) of k12-check-for-understanding, a skill in Anthropic's k12-teacher-skills repository.